Cutting the cost of a nightly job starts with evidence, and the edit comes last. The unpaid evidence is gathered first: the run's phases, what each thread was initially told, and the system prompts written for agents the plan defined. Next comes the plan itself, which takes one paid turn to obtain from the agent. Only after both does a developer alter the agent or the client code. In Claude Managed Agents (beta) the plan is the dynamic workflow of that specific run, and any change made without it should be reported as inferred from the run's events and threads.